**Q: Does the Brand Voice plugin search connected platforms in a particular order?**

Yes. To maximize coverage, the discover-brand skill in Tribe AI's Brand Voice plugin for Claude Cowork follows this sequence:

1. Notion AI Search, which has the broadest coverage through federation, meaning one search returns results from sources connected to Notion
2. Confluence, for enterprise documentation
3. Google Drive, for official brand documents
4. Box, for cloud-stored brand documents
5. SharePoint/OneDrive, for enterprise files
6. Slack, for brand discussions and decisions
7. Gong, for conversational brand patterns
8. Granola, for meeting transcripts and notes
9. Figma, for design-embedded brand guidelines

Notion comes first because of that breadth, and Figma comes last.